All further participation in a trial ends in one of five ways. Consent may be withdrawn for every study procedure, or the participant may be unreachable despite documented contact attempts and so be lost to follow-up. An investigator may find a safety concern that requires immediate study discontinuation, and a sponsor may terminate the whole study. Death is the fifth. These are the study withdrawal criteria listed by the clinical-trial-protocol skill, which Anthropic keeps in its GitHub repository anthropics/healthcare.